Claude Science keeps files on Anthropic's servers, stored with the chat they belong to. This covers both the files a user attaches for Claude to use and the figures, tables, and other files that Claude makes and sends back. Anthropic encrypts the files in transit and at rest. Other members aren't given the files unless the user shares them.